Writing a convenience method for the Anthropic SDK for Python, Jonas copied the whole argument list from a method that was produced by code generation. He worries about the two lists drifting apart later and asks what the project expects from him.

`REVIEW.md` in anthropics/anthropic-sdk-python addresses this in the section for the repository's own rules. A hand-written method that repeats a generated method's parameters is reported as Important when it has no `assert_signatures_in_sync` or `assert_overloads_in_sync` test. The rule gives existing examples of the pattern: `stream` and `parse` repeat the parameters of `create`.

The rule targets the missing test, and the repetition alone does not trigger it. Jonas can keep his copied parameters and add a test using one of those two assertions for his new method.